The maintainer of an open-source library wants to see whether an agent can carry a bug report all the way to merged code, including the awkward middle where a build breaks or a reviewer objects. She would rather not point an experiment at her real project yet.

`CMA_orchestrate_issue_to_pr.ipynb`, a Claude Managed Agents notebook in the anthropics/claude-cookbooks repository, fits this. It runs the chain issue → fix → PR → CI → review → merge through a mock `gh` CLI. It teaches multi-turn steering, and mid-chain recovery from both a CI failure and a review comment.

When she is ready for a real repo, a sidebar shows how to swap the file mount for a `github_repository` resource. That sidebar additionally needs `GITHUB_TOKEN` set, and a fine-grained personal access token with public-repo read is enough.